Where do the interfaces and controllers of `mobilertc.aar` belong in an Android app built on the Zoom Meeting SDK? The partner-built Zoom plugin for Claude gives them a layer of their own, listed separately from UI, meeting orchestration and backend signing. Its Android architecture guide calls this part of the app the SDK facade layer.